The value `https://api.anthropic.com` appears twice when Idira Secure Workload Access (SWA) is federated to the Claude API with spiffe-helper. On the workload side, spiffe-helper requests its JWT-SVID identity token for that audience in `helper.conf`:

```text
jwt_svids = [{
    jwt_audience       = "https://api.anthropic.com"
    jwt_svid_file_name = "token"
}]
```

On Claude Platform, the federation rule holds the same URL in `match.audience`. To admit only your workload, the rule also carries the complete SPIFFE ID in `match.subject_prefix`.